A `503` on a read of Slack channels or workspaces in the Claude Tag API can mean that one settings level couldn't be read. A level is a place that settings come from, for example the workspace or the organization's Slack defaults. Resending the same request is the fix. In this API, which is in beta for Claude Enterprise organizations, that error arises when the query parameter `include_inherited` is `true`, the value that asks for settings after inheritance.